Human review stands between a record and its preservation under Anthropic-managed encryption, apart from CSAM screening. In every other case a reviewer has to make an explicit decision, and the preserved record is handled under Anthropic's retention policy for commercial data. These requirements cover the narrow cases in which Anthropic preserves specific records outside a customer-managed encryption key (CMEK).